Agent Platform User (`roles/aiplatform.user`) is an example of a Google Cloud IAM role that lets an identity call Claude Models on Google Cloud (Google managed). What qualifies the role is that it contains the `aiplatform.endpoints.predict` permission. The requirement applies to the identity that actually makes the calls, and another IAM role also works if it includes that same permission.